`memory_version_id` is a read-only attribute of the `anthropic_beta_bedrock_memory` resource in the Anthropic Terraform provider. It gives the ID, in the form `memver_...`, of the memory version that holds the memory's current content. Memory versions don't have a flag that marks the latest one, so the way to identify it is to compare version IDs with this field.